**High-resolution and standard image tiers in the Claude API**

The high-resolution tier and the standard tier are the two sets of image size limits for Claude models. Each tier caps the long edge in pixels and the number of visual tokens, which are counted as `ceil(width / 28) * ceil(height / 28)`.

| Tier | Models | Max long edge | Max visual tokens |
|---|---|---|---|
| High-resolution | Claude 4.7 and later models | 2576 px | 4784 |
| Standard | All other models | 1568 px | 1568 |

A 1920x1080 screenshot costs 2691 visual tokens, which fits the high-resolution tier and exceeds the standard tier.